After every change that an agent proposes to a tide-table app for sailors, the developer runs the relevant test by hand and pastes the result back. She wants the agent to ask for a test run itself.

Claude Managed Agents supports this with a custom tool, one that the developer defines. In the TypeScript SDK, it is an entry in the `tools` array of `client.beta.agents.create`:

```typescript
{
  type: "custom",
  name: "run_tests",
  description: "Run the test suite",
  input_schema: {
    type: "object",
    properties: {
      test_path: { type: "string", description: "Path to test file" },
    },
    required: ["test_path"],
  },
  permission_policy: { type: "auto" },
}
```

The object schema has one required property, the string `test_path`. A call appears on the session's stream as `agent.custom_tool_use`, and its `evaluated_permission` decides whether her code runs it. Under `auto`, a call can pause for approval; when nobody is watching the run, the answer is `deny`.